Austin Lau, growth marketing lead at Anthropic, names two mistakes people make when choosing between Claude chat and Claude Cowork. The most common one, he says, is reaching for chat for everything and never feeling the difference Claude Cowork can make. The opposite mistake is giving Claude Cowork one-off questions and then waiting around for something chat would have answered in five seconds.